Anthropic's September 2026 research post on biomolecular modeling, as described in the Binder Gauntlet guide, tested a single Claude model working without sub-agents. The model had one NVIDIA H200, 24 hours of wall time, accelerated builds of the tools, a prompt of about 1,100 words and a reference sheet for the installed tools. The post reported in silico binding scores comparable to those of an earlier campaign, which could use sub-agents and about 100 times as many GPU hours. The guide cautions: "These are predictor scores, not laboratory results."